After a week of handing Claude whole projects, a bakery owner faces a different kind of problem. She is unsure whether to open a second location and wants to talk it over, test her reasoning and toss around names for the new shop. She wonders whether she should now frame everything as a job to hand off.

She should use Chat. In the Claude desktop app, Chat is the mode for turn-by-turn dialogue, and Claude Cowork is the mode for delegating an entire piece of work and getting it back completed. Cowork does not replace Chat. Chat remains the place to think through problems, draft and refine, brainstorm, ask questions and use Claude as a sounding board. Her expansion question and name ideas belong there. If she later wants a finished planning document assembled from her files and connected apps, that is work for Cowork.